The `aud` value in a Claude Tag identity token depends on where Federated agent access sends the token. A connected gateway sees the HTTPS address it was registered with, such as `https://gateway.example.com`; the console takes only a bare host on the standard port and stores it in lowercase. AWS sees `sts.amazonaws.com`, a value common to every organization's tokens, so the subject must be checked too. Google Cloud sees the full resource name of the workload identity provider, for example `//iam.googleapis.com/projects/123456789/locations/global/workloadIdentityPools/claude/providers/agents`.